Every Monday an operations lead at an energy services company in Budapest has to tell her director how one large residential site is doing. The site is set up as a project in InHeat, and she wants a regular overview of it without assembling one by hand.

The InHeat Control plugin for Claude includes a command for this:

```
/project-health
```

It produces a weekly health report for one InHeat project. The scope is a single project, which fits her need to report on that site alone. The command comes with the plugin, which she adds from its listing on the Claude marketplace at claude.com, together with the Inheat Control connector and the "control" skill. InHeat Control is read-only and is for InHeat customers in the European Union.